**Browser and computer actions during a streaming reply**

Browser and computer actions from a toolset follow three rules when they execute mid-stream in the Anthropic Python SDK tool runner. Each action first goes through its toolset's `confirm`. Holding one action makes the same toolset's subsequent actions in that reply wait alongside it until the loop body finishes. A failure drops those subsequent actions entirely. Mid-stream execution is turned on by passing `stream=True` and `run_tools_eagerly=True` to `client.beta.messages.tool_runner()`.